The `audit-support` skill in Anthropic's finance plugin (repository `anthropics/knowledge-work-plugins`) gives a list of example entity-level controls, meaning broad controls that operate at the organizational level and affect multiple processes. The first four items on that list are tone at the top and the code of conduct, the risk assessment process, audit committee oversight of financial reporting, and the internal audit function and its activities. The skill offers these examples as part of its guidance on SOX 404 control types.